**Why token counts can change with the number of user turns in a coding product**

Suppose one team ships a background coding agent that takes a request and runs unattended, while another ships a pair-programming assistant that chats back and forth. Even if both call Claude Sonnet 5, they can see different token consumption and different model behavior. The relevant distinction is between autonomous, asynchronous agents, which have one user turn, and interactive, synchronous agents, which have several. The interaction pattern is therefore one possible explanation when two Claude Sonnet 5 coding products differ in tokens used.